A director of platform engineering has a whiteboard full of ideas for using Claude beyond writing code: faster specs, automated review, safer releases. Some ideas clearly depend on others, and she does not know which to try first or how her current process would differ from a redesigned one.

The Claude Academy course "The AI-native SDLC playbook" teaches both things. It identifies what changes at each of six stages between a traditional software development lifecycle (SDLC) and an AI-native one. It organizes its practices as plays and teaches how to choose a first play from the playbook's dependency graph. She can then check that play's Getting started entry, where each play names its own prerequisites; several plays have none. The course assumes her organization already uses Claude Code.